A user might want the lowest mortgage rates currently available in Ontario, the best 5-year fixed rate among the top 6 banks, or the best variable rate options for a $600K mortgage in B.C. Between them, these requests cover two provinces and both fixed and variable rates. All three are example prompts suggested on the listing for Ratehub Mortgage, a Canadian mortgage rate comparison plugin in the Claude marketplace.